`~~category` is the placeholder notation used in the files of the marketing plugin in Anthropic's GitHub repository anthropics/knowledge-work-plugins. Two tildes followed by a category name stand for whatever tool the user connects in that category. As an example, `~~marketing automation` might mean HubSpot, Marketo, or any other marketing platform with an MCP server. The plugin is primarily designed for Cowork, Anthropic's agentic desktop application, and also works in Claude Code.